A deal team can receive its "what's blocking" report in the team channel from an agent that looks at the closing checklist every day. In the corporate-legal plugin of Anthropic's claude-for-legal repository, this agent also gathers status updates from email or Slack when a connection to them exists, and what it posts is the Mode 4 report of the closing-checklist skill. Its name is dataroom-watcher.